An agent with a large toolset, all of it set to `strict: true`, may need slimming down on the Claude API. Begin by keeping strict mode only for tools whose schema violations would cause real problems. If that isn't enough, flatten deep nesting, which compounds complexity when combined with optional fields. As a third measure, divide the strict tools among separate requests or subagents. Claude 5.5 and earlier models call for fewer optional parameters as well. These steps answer the structured outputs complexity limits and the error `Schema is too complex for compilation.`